**Response fields of a `fallbacks` request**

`fallbacks`, the beta Claude API parameter that retries a declined request on another model, reports its outcome in four parts of the JSON response:

- `.model` names the model that produced the message.
- `.stop_reason` is `"refusal"` if the whole chain refused.
- `.content` holds `fallback` blocks, which mark the switch points between models.
- `.usage.iterations` holds `fallback_message` entries, the served-by signal.